Theft, bribery, misrepresentation, espionage (electronic or otherwise), and breaching or inducing a breach of a duty to maintain secrecy are all included among "improper means" of obtaining a trade secret, with 18 U.S.C. § 1839(6) as the cited authority. Acquiring a secret this way is one route to misappropriation; the other is disclosing or using it in breach of duty. This is the working description given to Claude by infringement-triage, a skill of the ip-legal plugin in Anthropic's claude-for-legal repository.